**`managed-mcp.json` and Claude in Chrome in Claude Code**

`managed-mcp.json` is the file an administrator deploys to give Claude Code users a fixed set of MCP servers. By default it also blocks the built-in Claude in Chrome server in terminal sessions. Users no longer see the prompt to install the extension, and a session for someone who turned on Chrome by default opens without Chrome and prints no warning. When a user who could otherwise run Claude in Chrome launches the following command, Claude Code exits at startup with an error naming the `allowClaudeInChromeWithManagedMcp` setting:

```bash
claude --chrome
```